**I assumed every Zoom Client View app has to call setZoomJSLib at startup. Do I need it?**

It is not required. In Client View, the full-page meeting interface of the Zoom Meeting SDK for Web, `ZoomMtg.setZoomJSLib()` sets the CDN path, and that step is optional. The Client View skill in the partner-built Zoom plugin (anthropics/knowledge-work-plugins) says it is meant for China or custom hosting, and its initialization example leaves the line commented out. When you do need it, the call is:

```javascript
ZoomMtg.setZoomJSLib('https://source.zoom.us/{VERSION}/lib', '/av');
```

In the skill's flow it is the second step, placed after `ZoomMtg.checkSystemRequirements()` and before the WebAssembly preload calls `ZoomMtg.preLoadWasm()` and `ZoomMtg.prepareWebSDK()`.